Each fragment of preview text in Claude Managed Agents (beta) says where it belongs with two values. One identifies the `agent.message` it adds to (`event_id`), and the other identifies the content block it adds to (`delta.index`). The text itself is at `delta.content.text`. These fragments arrive after the message's `event_start` announcement, as events of type `event_delta`:

```json
{"type": "event_delta", "event_id": "sevt_01abc...", "delta": {"type": "content_delta", "index": 0, "content": {"type": "text", "text": "..."}}}
```